Claude Enterprise (OAuth) sign-in is one of the two deployment modes for the Claude for M365 audit trail, the telemetry that Claude for Excel, PowerPoint, Word, and Outlook send to a custom OpenTelemetry collector. In this mode the collector receives prompts, tool inputs and outputs, and document URLs. It also receives user identity, in the attributes `user.email`, `user.account_uuid`, and `organization.id`.